**Q: We run pattern consistency audits in Claude Cowork fairly often, and each time I re-supply our component list and the sheet of which team owns what. Any way to stop repeating that?**

Create a project from your design-system folder. Once you do, the component inventory and the ownership map stay attached for every audit that Claude runs, so each check for existing patterns begins with both in place. In practice these could be files such as `component-inventory.md`, listing your components, and `surface-ownership.csv`, recording which team owns each surface. Claude then has that reference material available whichever pattern you ask it to audit next.